**Why each subdomain needs its own link entry**

Declaring `https://example.com` to the Claude Connectors Directory doesn't cover `https://app.example.com` or `https://docs.example.com`, so a connector that opens both subdomains lists both. One entry does cover every path, port, and query string on its hostname, since Claude compares nothing except scheme and hostname when deciding whether to suppress the link confirmation prompt. This kind of allowed link URI entry is called an HTTPS origin.